# Pre-Release Checklist for a Cached Claude Request

Run through these items before shipping Python code that relies on prompt caching, the Claude API feature that caches large context to lower cost.

**1. The shape of `system` fits the caching method.** Automatic caching accepts a plain string, with `cache_control` passed as a request argument:

```python
import anthropic

client = anthropic.Anthropic()
client.messages.create(
    model="claude-opus-5-6",
    max_tokens=16000,
    cache_control={"type": "ephemeral"},
    system="You are an expert on this large document...",
    messages=[{"role": "user", "content": "Summarize the key points"}]
)
```

Marking the system prompt manually calls for a list, with `cache_control` inside the block beside `type` and `text`:

```python
system = [{
    "type": "text",
    "text": "You are an expert on this large document...",
    "cache_control": {"type": "ephemeral"}
}]
```

**2. The prefix is byte-identical between calls.** The prefix is the leading part of the request, and the cache matches against it. A one-byte difference at any point invalidates all content after that point.

**3. The system prompt is frozen.** Search the code that builds it for `datetime.now()`, UUIDs and unsorted `json.dumps()` output.

**4. Tools arrive in a deterministic order.** A tool set that varies from one request to the next is another silent invalidator.

**5. Volatile content has a deliberate position.** Anything that changes per request invalidates what comes behind it, so decide its placement instead of letting it land wherever is convenient.

**6. A repeat run shows reads.** Send the same prefix several times and print `response.usage.cache_read_input_tokens`. A value that stays at zero means a silent invalidator is at work, so revisit items 2 through 5.